**Q: I'm about to start the "Claude with Amazon Bedrock" course on Claude Academy and want to follow along properly. Which model do the examples run on? I figured Sonnet.**

The examples in Claude Academy's "Claude with Amazon Bedrock" course use Claude Haiku 4.5, not Sonnet. Haiku is the fastest of Claude's three model families, optimized for speed and cost efficiency rather than maximum intelligence. It shares Claude's core capabilities, including text generation, coding and image analysis, with Claude Opus and Claude Sonnet. Claude Haiku 4.5 also supports reasoning when you enable extended thinking with a token budget, although it won't decide on its own how much reasoning a request needs.